# The `BetaOrganizationTunnel` object

A successful call to the Claude Admin API's Archive Tunnel endpoint (beta, and deprecated in favor of `/v1/tunnels` on the Claude API) returns the MCP tunnel as a `BetaOrganizationTunnel` object. It has seven fields: `type`, `id`, `archived_at`, `created_at`, `display_name`, `domain` and `workspace_id`.

Identity comes from `type`, which is always `"tunnel"`, and from `id`, the tunnel's ID. A person-facing label lives in `display_name`, a string of 1–255 characters. The label is `null` in two cases, when it was never set and when it is withheld, so a `null` alone does not show that a tunnel is unnamed.

Routing depends on `domain`, the hostname that Anthropic assigns to the tunnel. An MCP server URL goes through the tunnel when its host is a subdomain of that value. For a tunnel whose `domain` is `a1b2c3d4.tunnel.anthropic.com`, the URLs routed through it are those with hosts beneath that name.

Two RFC 3339 datetime strings describe the lifecycle. The creation time is in `created_at`. The archival time is in `archived_at`, which holds `null` while the tunnel is not archived and therefore tells a client which state the tunnel is in.

Ownership is recorded in `workspace_id`, the ID of the Workspace that the tunnel belongs to. A tunnel in the default Workspace may report `null` here. The assignment is permanent, since a tunnel never moves to another Workspace.